**Q: Network access None in a Claude Code cloud environment. Does Claude still work? Can my code call the Claude API?**

Claude still works. A cloud session reaches the Anthropic API for Claude Code's own requests even at **None**, because they don't go through the session's network allowlist.

Calls that your code makes to the Anthropic API bypass the allowlist too, except for certain blocked calls. Starting the week of December 14, 2026, some Claude API calls made with another organization's credential fail in Anthropic-hosted sessions at **None** or **Limited**. Your Claude Console API keys count as another organization's, because sessions run in your claude.ai organization. Blocked calls include Messages, Files, and Managed Agents requests, and with an API key most of them return HTTP 403.